**Recording settings and analytics paths in the Zoom Meetings API**

`/meetings/{meetingId}/recordings/settings` holds a meeting's recording settings in the Zoom Meetings API, according to the partner-built Zoom plugin's reference (anthropics/knowledge-work-plugins). Its two operation IDs differ by one letter: GET is `recordingSettingUpdate`, despite being a read, and PATCH is `recordingSettingsUpdate`. Two neighbouring GET paths return analytics details and an analytics summary for a meeting or webinar recording.

```
GET    /meetings/{meetingId}/recordings/settings            recordingSettingUpdate
PATCH  /meetings/{meetingId}/recordings/settings            recordingSettingsUpdate
GET    /meetings/{meetingId}/recordings/analytics_details   analytics_details
GET    /meetings/{meetingId}/recordings/analytics_summary   analytics_summary
```